When several co-folding models, which predict a binder and its target as one complex, agree on a designed binder, the agreement counts only as correlated evidence, because the models have training data in common. Positive and negative controls have a limit too: they demonstrate that the pipeline is "not trivially fooled", which falls short of demonstrating binding. Both cautions belong to the limits language that the binder-gauntlet skill, in the anthropics/life-sciences repository, tells Claude to use in its validation dossier.